A wine-shop recommendation bot on the Claude API has six tools. Its developer tries two shortcuts: he hides all six at the start, and later reveals one by editing its entry in `tools`. Either shortcut can end in a 400 error.

Hiding is done with `defer_loading: true`, which keeps a tool out of Claude's context until something refers to it. At least one declared tool should stay non-deferred. When every tool is deferred, the request can be rejected with a 400 error that names `defer_loading`.

The second shortcut fails on models with preserved thinking, such as Claude Sonnet 5.6. Switching `defer_loading` on or off counts as changing `tools`, so the thinking after the change can become invalid and fail the prefix check. To reveal the tool, leave its entry untouched and name it in a `tool_addition` block of a system message, with beta header `inline-tools-2026-09-15` or `mid-conversation-tool-changes-2026-07-01`.